**Is Claude Managed Agents runtime rounded up to whole container hours, like I assumed from the code execution tool?**

No on both points. Claude Managed Agents bills a SKU called session runtime at $0.08 USD per session-hour, and it measures time to the millisecond. The meter covers only the time when the session's status is `running`, so 45 minutes of running time comes to $0.06 USD.

Container hours aren't part of the bill either. Session runtime replaces the code execution container-hour model for Managed Agents, and no separate container charge is added on top of it. Tokens are still billed in addition, at the model's rates. On Amazon Bedrock, AWS bills Managed Agents usage and this $0.08 rate doesn't apply.